A game studio has a Rust backend that generates character dialogue with Claude. Developers run it on laptops, production runs elsewhere, and a publishing partner wants it to reach Claude through that partner's cloud provider. The studio wonders whether each setup needs a separate client library.

The Anthropic Rust SDK, in public beta, handles all three. It can authenticate with an API key, with Workload Identity Federation, or with a profile from the `ant` CLI, Anthropic's command-line tool. A developer could use an `ant` profile locally while production uses either of the other methods.

Besides the Claude API, the SDK works with Amazon Bedrock, Claude Platform on AWS, Claude Models on Google Cloud (both Anthropic managed and Google managed), and Microsoft Foundry. The studio installs it with:

```bash
cargo add anthropic
```

Minor releases can include breaking changes until version 1.0.